Crunched, an AI Excel analyst for investors and advisors, shortened two specific workflows for its customers when running on Claude Sonnet 4.5, according to Anthropic's case study. Financial spreads that had taken 8+ hours came down to 1 hour. Company write-ups fell from 8 hours to 20 minutes. The case study presents both as examples of workflows that improved dramatically.